A non-lawyer who needs legal review of board minutes and has no lawyer to call is pointed to a regulator's referral service. In the US the contact is the state bar. England & Wales users go to the SRA or Bar Standards Board, while the Law Society is named for Scotland, Northern Ireland, Ireland, Canada and Australia, and other users are sent to their jurisdiction's equivalent. This guidance appears at the pre-adoption gate of board-minutes, a skill in the corporate-legal plugin of Anthropic's claude-for-legal GitHub repository.